Internal documentation, ticketing systems and analytics platforms are among the resources teams have connected to Claude Code, Anthropic wrote in May 2026. It added that the most sophisticated teams went as far as making structured search available as a tool Claude calls directly. In each case the connection gives Claude access to tools, data sources or APIs beyond its normal reach, and the extension point that provides it is the MCP server.